**Q: My script reads the Compliance API feed and crashed on an "unshared chat" event because the chat ID was null. I assumed every chat event has one. Is this a bug?**

It isn't a bug. The event you hit is `claude_chat_snapshot_deleted`, which `GET /v1/compliance/activities` returns when a user deleted, or unshared, a chat snapshot. On this activity `claude_chat_id` is optional and may be null, so your code has to tolerate its absence.

The field you can depend on is `claude_chat_snapshot_id`, a string that is always present. Key your handling on the snapshot ID. If you need the conversation as well, the `claude_chat_snapshot_created` activity carries both `claude_chat_id` and `claude_chat_snapshot_id` as required strings, so you can match on the snapshot ID.